An audio engineer, Kofi, is feeding meeting sound into his own speech analysis code, and he would like to receive it without compression. He asks which sound formats Zoom can send and which of them fits.

Zoom RTMS, which passes meeting media from a server to a client, identifies codecs with the `MEDIA_PAYLOAD_TYPE` enum. The RTMS data types reference in the Zoom plugin for Claude (anthropics/knowledge-work-plugins) lists four for audio:

```
1  L16    Audio - PCM uncompressed
2  G711   Audio - compressed
3  G722   Audio - compressed
4  OPUS   Audio - compressed
```

Kofi picks value 1, `L16`, because it is the only uncompressed audio codec in the list. The other three, `G711`, `G722` and `OPUS`, are compressed. One limit affects his choice: stereo audio is available only with `OPUS`, so choosing `L16` means working in mono.